The remote session list endpoint, `GET /v1/compliance/apps/sessions/remote`, is where Compliance API callers (Claude Enterprise only) obtain three values for a cloud session: `user.email_address`, `started_by_user` and `claude_project_id`. The messages endpoint for the same session embeds a `session` envelope of metadata, but it sets those three fields to `null` every time. `scheduled_task_id` behaves differently: the envelope reports the same value that the list endpoint does.